**What does `user_profile_id` actually do to a workspace?**

Setting `user_profile_id` on the Anthropic Terraform provider's `anthropic_workspace` resource attaches the user profile with that ID to the Workspace. From then on, every inference request through the Workspace must name this user profile. The API rejects a request that names no profile, and it rejects one that names a different profile.

The attachment is permanent. The profile can't be replaced or removed later, and a Terraform plan that changes the value fails. Deletion is restricted too: the user profile can't be deleted until every Workspace that has it is archived.